**Does Anthropic host the browser when Claude uses the browser use tool?**

*I want Claude to click around a website for me. Do I get a browser in the cloud when I turn the tool on?*

No, you supply the browser. The browser use tool in the Claude API is a client-side tool, meaning that your application carries out the work and Claude only requests it. Your code runs a browser, Claude sends calls such as `navigate`, `left_click` or `screenshot`, and your application executes each one against that browser and sends back the result. Plan for that piece of infrastructure before you start: something in your stack has to run the browser and perform the actions that Claude asks for.